# How to Reorder RBAC Groups in Claude Code Managed Settings

The RBAC Group order ranks the role-based access control groups that have Claude Code managed settings, from highest precedence to lowest. You change it through the Claude Code Managed Settings API, a beta for Claude Enterprise organizations only.

1. Get an organization-level Admin API key with the `write:claude_code_managed_settings` scope.
2. Read the current configuration and keep its `rbac_group_order_version`.
3. Build `rbac_group_order`, an array of strings. Include every RBAC Group that has settings, name each exactly once, and put the group with the highest precedence first.
4. Send the array and the version together. Neither parameter can be sent without the other.

```bash
curl https://api.anthropic.com/v1/organizations/claude_code/managed_settings/configuration \
    -H 'Content-Type: application/json' \
    -H 'anthropic-version: 2026-10-21' \
    -H 'anthropic-beta: ce-claude-code-managed-settings-2026-10-06' \
    -H "Authorization: Bearer $ANTHROPIC_API_KEY" \
    -d "{\"rbac_group_order\": [\"$FIRST_GROUP_ID\", \"$SECOND_GROUP_ID\"], \"rbac_group_order_version\": \"$ORDER_VERSION\"}"
```

The example assumes that exactly two groups have settings, and that `ORDER_VERSION` holds the value saved in step 2.

5. Act on the status code.
   - A `200` carries a `BetaClaudeCodeManagedSettingsConfiguration` object. Its `type` is `"claude_code_managed_settings_configuration"`, and it includes `mode`, `mode_updated_at`, `rbac_group_order` and `rbac_group_order_version`.
   - A `409` says that the order changed after your read. Read it again, base your change on the new result, and retry.
   - A `503` leaves the outcome open, because the write may have applied. Sending it again is safe.